The day record from `day_records.json`, in the morning-plant-pulse skill of Anthropic's Claude for Manufacturing plugin, gets one line in Claude's reply: its key, `data_complete`, the gap, and whether it was stored. On the Operations page, and in any reply that prints the page in full, the record instead appears as the field and value table that `shared/replies.md` asks for, with plain values like this row:

```
data_complete | false
```

The skill forbids showing it as a YAML or JSON block.